**Reaching Bedrock in a different AWS account**

Priya, a platform engineer, runs her company's Claude apps gateway in a shared tooling account, while Amazon Bedrock access lives in an account owned by the data team. She wants the gateway to borrow a role over there, and she would like each developer to get a separate session under that role.

The `assume_role` option on the gateway's Bedrock upstreams covers both wishes. An upstream is a backend that the gateway sends requests through. Claude Code 2.1.281, released September 23, 2026, added the option: the gateway calls Bedrock as an IAM role that it assumes through STS, and that role can belong to another AWS account when needed. One session per developer is optional. Priya sets `assume_role` on the Bedrock upstream so that the gateway assumes the data team's role.